**How few files a Claude Code plugin can have**

Two files are enough for a complete Claude Code plugin with one command: a manifest and a command definition. The manifest is `plugin.json`, placed in a directory named `.claude-plugin/`, and the command is a markdown file, `hello.md`, placed in a directory named `commands/`. Both directories sit directly under the plugin's root folder:

```
.claude-plugin/plugin.json
commands/hello.md
```

This two-file arrangement is the `hello-world` sample in `minimal-plugin.md`, an example in the plugin-structure skill of the plugin-dev plugin (anthropics/claude-plugins-official).